**Q: Who said the line about a team of five feeling like 15 with Claude?**

That was Jay Martin, Marketing and Communications Manager at Montgomery County Food Bank in Montgomery County, Texas. His full quotation in the food bank's Claude customer case study is: "If you want your team of five to feel like a team of 15, use Claude. It allows more focused and precise work." Martin was the early adopter who told President and CEO Scott Burns about Claude, after which the food bank signed up for a nonprofit license. The food bank has a staff of 46, about 14 of whom held paid Claude seats.